A project manager is writing the closing timeline for her company's Claude rollout. One line remains blank: the date the link between the corporate directory and Claude went live. The engineer who handled it has moved teams, and old emails only show when setup began.

The Compliance API activity feed has a dedicated record for this moment. The `org_directory_sync_activated` activity indicates that organization directory sync was activated, and it can be requested directly:

```
GET /v1/compliance/activities?activity_types[]=org_directory_sync_activated
```

Its optional `created_at` field supplies the timestamp for her timeline, and its `actor` shows the party behind the activity. She should not confuse it with `org_directory_sync_add_initiated`, which records only that directory sync setup was initiated, or with the `org_directory_resync_started` family, which covers individual resync runs.